"Who do I ask for a credential?" writes a developer at a veterinary clinic chain in the team chat. She is building a dashboard of what happens in the company's Claude organization, and two colleagues give her two different answers.

Either could be right, because the Compliance API, the interface for reading that activity, has two key types. The Claude product that the organization uses decides between them.

A Compliance Access Key is created in claude.ai by a primary owner or an organization owner, and it is available only to organizations in a Claude Enterprise tenant. A Console Admin API key is created in the Claude Console by an organization admin.

If the clinic chain is on Claude Enterprise, she asks an owner for a Compliance Access Key. If it is a standalone Claude Console organization on the Claude API, she asks an organization admin for a Console Admin API key.